**I spotted `compliance_keys_disabled` in our activity feed. Does that mean all our compliance API keys just got shut off?**

It doesn't. In the Compliance API (`GET /v1/compliance/activities`), `compliance_keys_disabled` is one kind of entry in the `updates` array of a `parent_organization_settings_updated` activity. It records a change to the parent organization setting that stops the parent's owners and admins from creating API keys with compliance access. The setting concerns the creation of new keys only: keys that already exist aren't affected, and neither are the keys of the organizations under that parent. The entry can also record the setting being changed in either direction, so compare `previous_value` with `current_value` (each an optional boolean or null) to see what actually happened.